**Need yesterday's Claude Code numbers each morning. What do I pass for the date, and is there an hourly breakdown?**

Put yesterday's date in `starting_at`. This required parameter of the Claude Code Analytics API selects the one day to report on, written as a UTC date in YYYY-MM-DD format. A job running on September 9, 2025 would send:

```bash
curl "https://api.anthropic.com/v1/organizations/usage_report/claude_code?\
starting_at=2025-09-08" \
  -H "anthropic-version: 2026-10-21" \
  -H "x-api-key: $ANTHROPIC_ADMIN_KEY"
```

The metrics are aggregated daily, so you get figures for that day rather than hour by hour. Despite its name, `starting_at` doesn't open a range: the response covers that single day only. The call needs Admin API credentials.